**Where to look for headers and for typed errors on a modern MCP connection**

Under SEP-2243 and SEP-2575, the 2026-07-28 MCP era standardizes `Mcp-*` headers and expands the set of JSON-RPC errors, so one failure can be read at two layers in the MCP Inspector. To check a mirrored header, a decoded sentinel value or a status such as `400 Bad Request`, open the **Network** tab. To read that failure as a typed spec error, for example `-32022` UnsupportedProtocolVersion, switch to the **Protocol** tab.